One tool definition in the beta Messages API of Claude Platform names a model of its own through a required `model` field. It may additionally set `max_tokens`, `max_uses`, `caching`, `cache_control`, `allowed_callers`, `defer_loading` and `strict`, none of which is mandatory. This is the advisor tool, identified by `name: "advisor"` and `type: "advisor_20260301"`. Replace `MODEL_ID` below with an actual model identifier.

```json
{
  "type": "advisor_20260301",
  "name": "advisor",
  "model": "MODEL_ID",
  "max_uses": 2
}
```